At the end of each hive inspection, a beekeeping app wants to shrink its chat with Claude to a short recap. The developer is unsure who throws away the old messages afterward.

On-demand compaction, a Claude API beta enabled by the `compact-2026-09-04` header, suits a recap at a moment the app picks. The app sends the conversation with `"compaction": {"type": "summarize"}` on a supported model and receives one `compaction` block holding the summary. Cleanup is then the app's job. It deletes exactly the messages that went into that request and makes the block the first thing in `messages`.

Threshold compaction, a different kind of compaction, reverses both points: its block comes after the messages it summarizes, and the API drops those messages for the developer. The beekeeping app cannot count on that help, because summarized messages left ahead of an on-demand block cause a 400 error.